**Q: I'm new to NVIDIA OpenShell. My understanding is that when the sandbox blocks an agent's request, the agent is meant to ask for a small policy change rather than find a way around the block. Is that right?**

Yes. The OpenShell Policy Advisor guide (from OpenShell v0.1.2, included in anthropics/claude-quickstarts) gives the agent this goal: "Draft the smallest policy proposal that allows the user's current task without giving the sandbox broad new network access." The proposal is measured against the task at hand, so it should open only what that task needs.

The agent does not decide the outcome. According to the guide, the developer approves or rejects the proposal, and the agent is told plainly: "do not try to bypass policy."